The message stream is the preferred place to capture a plan from a Claude Agent SDK (Python) agent running in plan mode, `permission_mode="plan"`. During streaming, the text blocks of each message's `msg.content` are collected, and afterwards the content between `<plan></plan>` tags is extracted. This approach is the cleanest because the plan comes directly from the agent's response. For each streamed `msg`, with `plan_content` as a list:

```python
if hasattr(msg, "content"):
    for block in msg.content:
        if hasattr(block, "text"):
            plan_content.append(block.text)
```